A language-tutoring app built on Claude will be re-tested whenever its prompt or model changes. The developer is choosing between real lesson transcripts and invented ones as test cases, and figures that real data always wins.

Real transcripts are the highest-fidelity inputs for an eval (a set of inputs, a way to run the app and a way to grade outputs). The `/claude-api build-eval` workflow adds a condition, though: the data has to be something the team can keep. An eval built on data that must be deleted can't be re-run next quarter, and that makes it worse than a synthetic eval that can be.

So before pulling transcripts, the developer checks whether a retention policy will force their deletion. If none applies and the data holds no PII that can't sit in a repo, real transcripts are the first choice. Otherwise, rewriting them into synthetic equivalents is one available option.